**Q: Redacted thinking blocks look like junk to me, since I can't read them. I assume they're empty placeholders and I should strip them from the conversation history?**

They aren't empty. With extended thinking enabled in the Claude API, a redacted thinking block is what you sometimes get instead of readable reasoning, when internal safety systems flag Claude's thinking process. The block contains the actual thinking in encrypted form.

That encrypted content has a purpose: it lets you pass the complete message back to Claude in future conversations without losing context. You can't read the reasoning, but it travels with the message. To preserve that context, send the message back whole, with the redacted thinking block included.